**Looking up one model instead of keeping notes by hand**

Priya maintains a chatbot for a furniture retailer. She keeps a spreadsheet of details about the Claude model her service calls, and she updates it by hand whenever she remembers to. She would rather have a script ask for the details of that one model directly.

The Claude Models API has an endpoint for this, called Get a Model. It is an HTTP GET request to `/v1/models/{model_id}`, and it retrieves one specific model. Priya puts the model's identifier at the end of the path:

```bash
curl https://api.anthropic.com/v1/models/claude-opus-5-5 \
    -H 'anthropic-version: 2026-10-21' \
    -H "Authorization: Bearer $ANTHROPIC_API_KEY"
```

A successful call returns HTTP 200 with a `ModelInfo` object that describes the single model named in the path, so her script reads the details from the API rather than from the spreadsheet.